An office manager at a small architecture firm hears that an AI assistant can now work inside the Microsoft programs her team uses all day. Before she mentions it at the staff meeting, she wants to know which parts are finished releases and which are still being tested.

Anthropic's announcement titled "Collaborate with Claude across Excel, PowerPoint, Word and Outlook" separates the four apps into two groups. Claude for Excel, Claude for PowerPoint and Claude for Word became generally available. Claude for Outlook entered public beta, open to all paid plans. She can therefore tell the staff that, at the time of the announcement, the spreadsheet, slide and document add-ins were full releases, while the email add-in was a beta that her firm could use on a paid plan.